A deputy general counsel at an airline caterer reviews his team's letter preparation each Friday. For every file he wants to see its stage, the agreed stance, and whether the lawyer judged it important.

The intake.md template of the `/demand-intake` skill, in Anthropic's claude-for-legal litigation-legal plugin, gives each file one layout. It opens with a work-product header and a status:

```markdown
**Status:** intake | ready-to-draft | drafted | sent | closed
```

Next come Posture (tone, response window, marking and signer, which the draft skill reads), Parties, Triggering event, Legal / contractual basis, Desired outcome, Deadlines, Prior outreach, Distribution, Strategic (if applicable) and a Seed documents table. A Materiality assessment closes the file, setting the heuristic's verdict beside the user's own:

```markdown
**Auto-heuristic says:** [material / immaterial — with reasoning]
**User call:** [material / immaterial / TBD at post-send]
```